Producers at a podcast network on Claude Enterprise start with a claude.ai conversation about an episode, and the work often carries on in the cloud. A developer writing an end-of-season tidy-up job wants the summary line to say "conversation and all background work removed."

That line would overstate things. In the unified Claude experience, a chat can continue in a session in the cloud, and the Claude Compliance API returns it as one chat. Calling Delete chat on it deletes the chat and also the cloud sessions that were started for that chat. It goes one level only: if one of those sessions started further sessions, Delete chat does not delete them.

The summary should report the chat and its directly started sessions as removed, and claim nothing more. The call needs a Compliance Access Key with `delete:compliance_user_data`, and its effect is permanent.